`science_metrics` carries Claude Science activity in the Claude API's List User Activity response (`GET /v1/organizations/analytics/users`; Claude Enterprise plan, `read:analytics` scope). It contains `delegation_count` (handoffs to a specialized agent), `message_count` (messages sent), `remote_compute_job_count` (remote compute jobs launched from Claude Science sessions), `skills_used_count` (total skill invocations) and `distinct_session_count` (distinct sessions). That session count is approximate in date-range mode, with typical error under 2%, and null on aggregated rows where a distinct count cannot be computed.